**Troubleshooting: lost conversation turns and oversized uploads in the Anthropic API**

The explanations below follow reference answers from the evaluation in the Claude Cookbook guide to retrieval augmented generation, published July 2, 2024. Numeric limits reflect the Claude documentation of that date.

**Symptom: Claude's reply ignores what the user said two messages ago.**

*Cause:* The Anthropic Messages API is stateless, meaning one request carries nothing over to the next. An application that sends only the newest user message gives the model no earlier turns to work from.

*Fix:* Keep the conversation in your application and send all of it with each call. Three requests in one conversation look like this:

```
Request 1: user turn 1
Request 2: user turn 1, assistant reply 1, user turn 2
Request 3: user turn 1, assistant reply 1, user turn 2,
           assistant reply 2, user turn 3
```

**Symptom: a file fits on claude.ai but is too large for the API.**

*Cause:* The two surfaces had different ceilings. As of the July 2024 evaluation, an API upload could be at most 5MB, while claude.ai allowed 10MB. A 7MB file therefore fell inside the claude.ai limit and outside the API limit.

*Fix:* Check a file against the limit of the surface that will receive it, not the one where you first tried it.

**Symptom: you want a working example of an API feature before writing your own code.**

*Fix:* Open the Claude Cookbooks. They are interactive Jupyter notebooks that demonstrate API functionality, and PDF uploads and embeddings were among the topics named in the evaluation.